Per-request key overrides written against `X-Api-Key` stop replacing the client's key in SDKs for Claude API version `2026-10-21`. The Python, TypeScript, Go and PHP SDKs end up sending the two keys together. To substitute a key on one request, give `Authorization` the value `Bearer ` followed by that key, using `extra_headers` in Python and Ruby, `headers` in TypeScript or `extraHeaders` in PHP. Go has a dedicated option, `option.WithAPIKey`:

```go
client.Messages.New(ctx, params, option.WithAPIKey(otherKey))
```